Something bothers a front-end engineer about her review setup: the images that the reviewing agent inspects were all captured by the agent being reviewed. She would prefer that the reviewer look at the live application.

The "Browser-verified evaluator" pattern in anthropics/cwc-long-running-agents does that. By default, the repository's evaluator subagent reviews the diff and the screenshots from a context window that never saw the build. The browser-verified version lets the evaluator open the running app itself instead of trusting the builder's screenshots.

To set it up, she adds `@playwright/mcp` or Claude in Chrome to `tools:` in `agents/evaluator.md`. The pattern is listed in the README's "Going further" table, which points to the frontend design part of Anthropic's article "Harness Design for Long-Running Application Development" for Playwright MCP usage.